**The request `cursor` in `events/subscribe`**

In SEP-3415, the Model Context Protocol Events extension (created 2026-10-05, Final), the `cursor` parameter of `events/subscribe` tells the server where webhook delivery should begin. `"cursor": null` means "start from now". A non-null value requests replay from that position, and it is honored when the event type is backed by a durable upstream. The client owns the cursor: the server does not persist a cursor position per subscription across restarts.